`modelcontextprotocol/ext-apps` is the GitHub repository that holds both the specification and the SDK for MCP Apps, the official Model Context Protocol (MCP) extension for interactive user interfaces. The SDK package it contains is named `@modelcontextprotocol/ext-apps`. The repository lives at https://github.com/modelcontextprotocol/ext-apps, and the MCP Apps Working Group is the group that defines, evolves and maintains the extension specification and the SDK kept there.